**Q: I drive the Claude SDK tool runner by hand, calling `generateToolResponse()` on each turn. We're on the latest release. Any remaining risk from failed responses?**

Yes. Updating stops the older behaviour in which the tool runner (beta) could run a `tool_use` block with incomplete input, but some paths remain in current releases:

- `generate_tool_call_response()` / `generateToolResponse()` still runs the incomplete call.
- Adding that turn with `pushMessages()` or `setMessagesParams()` runs it too.
- With `run_tools_eagerly` / `runToolsEagerly`, a complete call can run before the stop arrives, so it may execute before you know how the response ended.

Before using the first two paths, confirm that `stop_reason` is `tool_use` and, on a stream, that `message_stop` has arrived.